**Q: Exporting a Zoom whiteboard is a single GET on the whiteboard that returns the file, right?**

It isn't. Export in the Zoom Whiteboard API is task-based and uses three separate endpoints, as inventoried in the Whiteboard reference of the Zoom plugin, a partner-built Claude plugin in Anthropic's knowledge-work-plugins repository:

```
POST /whiteboards/export
GET  /whiteboards/export/task/{taskId}/status
GET  /whiteboards/export/task/{taskId}
```

The POST creates a whiteboard export (`Createwhiteboardsexport`). The path ending in `/status` gets the export generation status for a task (`Getwhiteboardexportdatagenerationstatus`). The same task path without `/status` downloads the export (`Downloadwhiteboardexport`). Both GET calls identify the export task by `{taskId}` rather than by a whiteboard ID.